How much control is needed? How complex is the problem domain? What resource constraints apply? Is deep domain expertise required? An enterprise team choosing an AI agent architecture is asked to settle these questions first, so that the complexity of the design reflects its business value and the choice is not driven by technical sophistication. Together they make up the decision framework in Anthropic's guide "Building Effective AI Agents."